One shared config file feeds every agent at a pet-boarding chain, so the small agent that answers pickup-time questions is created with the same long list of expertise packages as the accounting agent. Front-desk staff complain about the wait before a new conversation gets going.

The list is a likely contributor. In Claude Managed Agents (beta), those packages are skills, and mounting more of them increases the time a session's sandbox needs to start. The remedy is to attach only what each agent needs for its task, chosen in the `skills` array at agent creation. In Python, the accounting agent might keep a single entry:

```python
import anthropic

client = anthropic.Anthropic()

agent = client.beta.agents.create(
    name="Boarding Accounts",
    model="claude-opus-5-6",
    system="You reconcile boarding invoices.",
    skills=[{"type": "anthropic", "skill_id": "xlsx"}],
)
```

The pickup agent gets its own short list. Trimming also saves context, because each skill uses a modest part of the context window.